`managed-agents-2026-04-01` is the beta header that session endpoints use in Claude Managed Agents. Its scope includes attaching a memory store, the beta resource that persists text documents across sessions, to a session. Calls to the memory store endpoints themselves are a separate case: they use `agent-memory-2026-07-22`, except on Amazon Bedrock, where they also use `managed-agents-2026-04-01`.